Every time Lucía's finance agent loads its reporting workflow, it pastes in every script and reference document from the folder, and the context swells before any work starts.

Agent Skills handles this by listing bundled resources. A dedicated activation tool, which takes a skill name and returns the `SKILL.md` content, can also enumerate the supporting files in the skill directory (scripts, references, assets), but it should not eagerly read them. The model loads specific files on demand with its file-read tools when the skill's instructions reference them. A listing carries paths only:

```xml
<skill_resources>
  <file>scripts/extract.py</file>
  <file>references/pdf-spec-summary.md</file>
</skill_resources>
```

For a large skill directory, Lucía can cap the listing and note that it may be incomplete.